**Worked example: reviewing draft questions before creating a smart report**

An admin at a Claude Enterprise organization has smart reports turned on and is preparing a report on how the sales team uses Claude. A smart report analyzes sampled transcripts and can answer custom questions, but those questions cannot be about restricted topics. The admin checks five drafts against the restricted categories.

**Draft 1: "Which tasks does the team repeat often enough to package as a shared skill?"** This concerns the work itself and touches no restricted category. The admin keeps it.

**Draft 2: "Does Claude usage differ by employees' age or national origin?"** Both attributes are protected characteristics. That category lists race, ethnicity, national origin, religion, gender identity, age, disability, and immigration status. The draft is cut.

**Draft 3: "Are people frustrated with the regional director, Sam?"** Feelings about a specific named person come under sentiment about people. Asking about Sam's own morale would land in the same category. This draft goes as well.

**Draft 4: "Has anyone drafted a discrimination complaint?"** The harassment, whistleblower, or legal category takes in complaints of harassment or discrimination, whistleblower reports, and privileged legal content concerning the workplace. The admin removes it.

**Draft 5: A template question, edited to read "What family or money problems do people bring to Claude?"** Family and personal finances are part of personal life, a category that also spans relationships, personal legal troubles, and other life outside work. Starting from a template makes no difference, since the rule covers customized template questions and self-written questions alike.

Only the first draft goes into the report. The admin has no option to lift the restriction for the other four, because the guardrail cannot be turned off.